`contact_center_role:read:admin` is the classic Zoom OAuth scope for viewing contact center role information, with three associated APIs: Get a role, List roles and List users of a role. Its partner, `contact_center_role:write:admin`, manages role information through seven APIs: Create a role, Update a role, Delete a role, Duplicate a role, Assign a role, Unassign a role and Delete role privileges. Both Zoom Contact Center scopes are catalogued in `classic-scopes.md`, part of the Zoom plugin in anthropics/knowledge-work-plugins.